The S&P Global funding-digest skill's sector seed reference sets an order of fallbacks for company lookups with `get_info_from_identifiers`. When a brand name returns empty results, the next attempt uses the S&P Global legal name. A second failure may mean that the company is not indexed yet. As a last resort, the `company_id` is passed directly as the identifier. For Together AI, that sequence runs from the brand to "Together Computer, Inc." and then to C_1860042219.